`list_amount` reports cost at list prices in a Usage and Cost Analytics API cost row, including rows of the beta Claude Enterprise reports by claude.ai project and project tag. Its companion, `amount`, reports cost after discounts and before any credits. Use `amount` to charge departments, keeping in mind that it might differ from the invoice. For organizations on a seat-based Enterprise plan, usage that seats cover is left out of both fields.